A read loop can be left waiting with no closing event if a C# client reconnects to a Claude Managed Agents session (beta) that has nothing more to report. Two checks, made on the status and history before reading the new stream, prevent it. First, has the session ended, with status `terminated`? Second, is the latest status event an idle for some reason other than `requires_action`, with no later `user.message` or `user.define_outcome`? A yes to either means the client should stop.